# Help desk thread: "My plugin upload keeps getting refused"

**Dana (developer):** We are on Claude Enterprise. I asked Claude to run my upload script against `POST /v1/organizations/plugins` in its sandbox and got a 403. My key has `write:plugins`.

**Platform team:** Look at `error.details.error_code` in the response body. If it says `sandbox_egress_restricted`, the key is not what the error is about. The Plugins API returns that code when a request comes from a sandbox in which Claude runs code and the sandbox has restricted network access. Send the request from outside it.

**Dana:** That was the code. From my laptop I now get 400 `unsupported_charset`.

**Platform team:** Your `Content-Type` header names a charset the API does not take. Uploads and `validate_archive` requests accept UTF-8, ISO-8859-1, or US-ASCII, or no charset at all.

**Dana:** My HTTP wrapper was appending UTF-16. I removed it. Next: 409 `skill_name_taken`.

**Platform team:** That applies to plugins in the library marketplace. One of your plugin's skills has the same name as an organization skill, and `details.skill_name` tells you which. You can retry with an upload that has no skill of that name, or remove the organization skill in claude.ai. The same advice holds for a version of an existing plugin.

**Dana:** I renamed mine and it went through. A colleague saw `cmek_key_network_blocked` last week. Was that the sandbox too?

**Platform team:** No. That code and `cmek_key_disabled` are both 400s, and both mean our customer-managed encryption key was unavailable. Editing the plugin would not have helped. Creates, version creates, archive downloads, and served-version changes fail that way until the key is restored.